During onboarding, Tres Finance should be left to choose its own defaults for a commit, its on-chain data collection job. Claude is therefore told to send no dates and no earlier commit's ID unless the user specifically wants a date range or wants to retry a particular commit. If a range is requested, the dates go through in ISO 8601 UTC, and the range must be confirmed in the pre-run summary before anything fires. The inputs in question are `fromDate`, `toDate` and `commitId` on the `triggerCommit` mutation, and the rule comes from the TRES Finance plugin's `tres-data-collection-commit` skill for Claude Code.